**Spotting sessions blocked by `allowedProviders`**

An organization that restricts API providers with the managed `allowedProviders` list can see in its telemetry when that list stops a Claude Code session. Two situations count: the session would have used a provider the list doesn't permit, or it would have sent a provider's traffic to a host the list doesn't permit. In either case, Claude Code v2.1.285 or later sets `error.type` to `"provider_not_allowed"` on a `refused` `claude_code.managed_settings_resolved` OpenTelemetry event. No refusal event is exported from an interactive session in an untrusted folder.